Cut positions in keep-tail compaction, a Claude Messages API beta, decide which messages get summarized and which are sent word for word after the summary block. When thinking blocks are sent back on a model with preserved thinking, one of the conditions for kept thinking restricts the cut. Two positions satisfy it: the gap between an assistant reply and the `user` message that follows, and the end of a request the application has already made. The remaining conditions for kept thinking still have to hold for the thinking in the kept turns to stay valid.